Beatrix plans events and has a ZIP of her run-of-show template and instructions, packaged as a custom skill, a folder with a `SKILL.md` file that Claude loads for matching tasks. She can't find where it goes in the Claude desktop app.

1. In the desktop app, she selects **Customize** in the sidebar, then **Skills**, or **Plugins** if the sidebar shows that instead. In claude.ai, the page is https://claude.ai/customize/skills/yours.
2. She selects **Add**, then **Upload skill**. If the menu lacks **Upload skill**, she selects **Upload plugin**.
3. She drops in the file or browses for it. On the **Plugins** page, **Upload skill** starts uploading as soon as the file is added.
4. If an **Upload** button appears, she selects it.

The skill is then listed with her skills. On Team and Enterprise plans, skills must be turned on and organization settings must allow uploads.